**How to prepare and explore a first round in Claude Design**

Claude Design is Anthropic's beta tool for making visual work, such as prototypes, slide decks and animations, together with Claude. These steps follow advice that Nate Parrott, a product designer at Anthropic, published on July 24, 2026.

1. **Decide what you want before you sit down.** Parrott holds that telling Claude what you need up front is the best and most efficient route to output that matches your vision. He does this thinking away from the computer. Sometimes he types prompts into the Notes app on his phone, sometimes he records a voice note on a walk and pastes the transcript later, and sometimes he dictates with Claude Design's voice button.

2. **State the look.** According to Parrott, Claude falls back on one of its favorite aesthetics when nobody directs it. Name the fonts and colors you want, or supply a moodboard, meaning a set of images for inspiration. If you have neither, ask Claude to brainstorm font-and-color pairings and go back and forth until one feels right.

3. **Ask for wireframes when fidelity doesn't matter.** A wireframe shows a design's structure without finished visuals. Parrott says wireframes come back much faster and keep Claude's attention on the higher-level structure, so you can try many ideas quickly.

4. **Request ten options, then remix.** Expect most of them to be weak; Parrott considers that fine, because one or two will be good. His sample follow-up combines the survivors: "I like option B and a little of option D. Give me five riffs that smoosh those together."